The `format` in `output_config`, used for structured outputs, normally follows a request to its fallback model in the Claude API's server-side fallback beta. A `fallbacks` entry can clear it. With `server-side-fallback-2026-07-01`, set `output_config` or `format` to `null` on the entry. With `server-side-fallback-2026-06-01`, an entry's `output_config` that omits `format` has that effect. A request with a schema might get no fallback. When a refusal interrupts a stream, unfinished JSON may precede the `fallback` block, so read the last `text` block.